**`BetaManagedAgentsDeploymentRun`**

`BetaManagedAgentsDeploymentRun` is the object that the Claude API's beta Get Deployment Run endpoint (`GET /v1/deployment_runs/{deployment_run_id}`) returns. It represents a deployment run in Managed Agents. The object is a record of a single deployment execution, and it has two defining properties: it is persistent, and it is append-only. One object corresponds to one execution.